Three actions are ruled out for the current organization of a Claude Platform customer with Legacy Zero Data Retention (ZDR) and a Business Associate Agreement (BAA). The customer shouldn't link it from another organization, shouldn't pick **No** when asked its PHI question, and shouldn't ask for it to be recorded as free of protected health information (PHI). The organization could hold PHI already, so it has to remain without the no-PHI record associated with the Enterprise Frontier Safeguards (EFS) beta.